The incident-response skill in Anthropic's Engineering plugin lists its triggers in its description. They include the phrases "we have an incident" and "production is down", an alert that needs severity assessment, a status update in the middle of an incident, and the writing of a blameless postmortem after resolution. Its argument is an incident description or an alert, as its argument hint and usage line show:

```
argument-hint: "<incident description or alert>"
```

```
/incident-response $ARGUMENTS
```